Marguerite, a data analyst learning to build health APIs, has two things to record. One record must point to another record on the server, and a patient must carry the record number that the hospital assigned. She keeps mixing up the two shapes.

The data type patterns in the fhir-developer skill, part of Anthropic's Claude for Healthcare plugin, show both. A FHIR Reference points to a resource. It has a `reference` field in the form `ResourceType/id` and a `display` field with readable text:

```json
{"reference": "Patient/123", "display": "John Smith"}
```

An Identifier has a `system` URL and a `value`:

```json
{"system": "http://hospital.example.org/mrn", "value": "12345"}
```

So Marguerite uses `reference` and `display` for the link to the patient, and `system` and `value` for the hospital's number.